A developer is building a relay that reads Claude's live output over HTTP and forwards only the JSON payloads to smart kitchen displays. He worries that the displays won't be able to tell one kind of payload from another, and he plans to add his own label to each one.

The Claude Messages API already labels them. When a request sets `"stream": true`, the response arrives as server-sent events (SSE), and every event has a named event type and associated JSON data. The type appears in two places. One is the SSE event name, for example `event: message_stop`. The other is the `type` field inside the JSON data, which matches the event name. The displays can therefore read `type` from each forwarded payload and decide how to handle it.